**When I add a colleague to a workspace in the Claude Console, do I set the role then or afterwards?**

You set it in the same step. Go to the Members page at `platform.claude.com/settings/members` and click **Add to workspace**. Select three things: the workspace, the organization member you're adding, and their workspace role, such as Workspace Developer or Workspace Admin. Click **Add to workspace** a second time to confirm.

Workspace Billing can't be assigned by hand, because it's inherited from the organization billing role. These steps also don't apply on Claude Platform on AWS or Claude Models on Google Cloud (Anthropic managed), where the cloud provider's IAM controls access instead.